**We run Claude Desktop on 3P through a gateway and I'm trimming the model list. Does Auto mode depend on anything being in there?**

For now it does. Until Auto mode's built-in check ends, Auto mode on a gateway needs one of two things in `inferenceModels`, the key that lists the picker's models. The first option is an entry for `claude-sonnet-5`. The second is an Opus entry or an older Sonnet entry that is tagged by tier; the entry attribute that names a model's Claude tier is `anthropicFamilyTier`. An Opus entry tagged that way looks like this, provided the ID matches what your gateway's `/v1/models` endpoint returns:

```json
[{"name": "claude-opus-4-8", "anthropicFamilyTier": "opus"}]
```